A security architect is reviewing a plan to connect Claude to her company's private MCP (Model Context Protocol) servers. Traffic would pass through Cloudflare, and she wants to know exactly what protects it and whether Cloudflare could see the requests.

MCP Tunnels, in private beta, secures the connection with three independent layers. The outer layer is mTLS (mutual TLS) between Anthropic and Cloudflare, with IP validation. The inner layer is TLS that encrypts payloads end-to-end from Anthropic's backend to the customer's MCP Gateway, the Anthropic-provided component that runs in the customer's network. This inner layer is designed so that Cloudflare cannot read MCP payloads. The third layer is OAuth authentication at the application level on each MCP server, which the customer configures.